**Q: I'm new to this. I pasted the TypeScript sample for receiving Claude file uploads and `createTarget` is undefined. Which package exports it?**

None does. It is one of the names you write yourself, above the sample. Anthropic's samples for the experimental MCP File Uploads and Downloads extension expect three tool functions from you: `listTools`, `createTarget`, and `secondCall`. In the Python sample they are `list_tools`, `create_target`, and `second_call`.

`createTarget` returns a signed URL, where the file will be sent, and `requestState`, a string that your server creates and Claude sends back unchanged on the second call. The TypeScript sample calls it like this:

```ts
const { url, requestState } = await createTarget(params, ctx);
```

Python uses `url, request_state = await create_target(params, ctx)`.